**Is StubHub's use of Claude limited to customer support, or do its developers use it too?**

Customer support was StubHub's primary Claude use case at the time of Anthropic's case study, but the company was expanding beyond it. StubHub's engineering team was trialing Claude Code to help developers write, edit and fix code. The case study describes this as a trial. It presents the two efforts together as StubHub's dual AI approach, in which one side increases employee productivity and the other transforms the experience of customers.